Highest precedence first is the order in which the Claude API returns the RBAC (role-based access control) Groups that have Claude Code managed settings. An organization that wants to see which of its groups carry such settings, and how they rank against one another, sends this request:

```
GET /v1/organizations/claude_code/managed_settings/rbac_groups
```

This beta operation has the name List RBAC Group Claude Code Managed Settings.